Loading one day of Zoom meetings into a data warehouse every night takes a date range covering only yesterday. Splitting yesterday's ISO timestamp at `'T'` leaves the date alone, and that single value serves as both the start and the end of the range.

```javascript
const yesterday = new Date(Date.now() - 24 * 60 * 60 * 1000);
const from = yesterday.toISOString().split('T')[0];
const to = from;
await exportToDataWarehouse(from, to);
```

In the Usage Reporting & Analytics guide of the Zoom plugin for Claude, this code runs at 1 AM each day inside `cron.schedule('0 1 * * *', ...)`, provided by the `node-cron` package.